**My boss doesn't want raw SEO data, she wants a short summary. Am I right that Claude can write one from what Rampify collects?**

That's right, according to Rampify's listing in the Claude marketplace. The listing says Claude can turn what Rampify captures into an exec memo, a slide outline or a Slack update, written in your company's tone. Rampify is the SEO and AI search visibility plugin that gathers the data, through site audits, keyword research and Search Console insights, and Claude reshapes that material into one of those formats for the people who need to read it.